CMEK, short for customer-managed encryption keys, encrypts stored data under a key that you manage, but its coverage is not absolute. Anthropic may preserve specific records under Anthropic-managed encryption in three narrow cases:

1. The law requires Anthropic to retain the records.
2. There is an exigent risk of serious harm.
3. Section D.4 of Anthropic's Commercial Terms of Service has been violated, or equivalent terms in the customer's other applicable agreement with Anthropic.